**My understanding is that only the thinking I can see in the response uses up my output limit. Does that still hold once I turn on strict tools?**

Not always. With strict tool use on the Claude API (`strict: true` on a tool, so that its inputs follow your JSON Schema), a call can fail to match its schema or can name a client tool that the request doesn't contain. After such a call, thinking that never appears in the response can still count toward your output token limit, so the visible thinking may understate what was consumed. A second effect comes from the same cause: the response might include no further thinking blocks. Code that expects a thinking block later in that response should tolerate its absence.